`thinking.display` is the Claude Messages API field that controls whether progress updates, Claude's short notes between tool calls, arrive with text. Give it the value `"updates"` on a supported model such as `claude-opus-5-5`. The setting is in beta, so each request must also carry `thinking-display-updates-2026-08-18`. In the Python SDK, the two arguments to `client.beta.messages.create` look like this:

```python
thinking={"type": "adaptive", "display": "updates"},
betas=["thinking-display-updates-2026-08-18"],
```